**"Review, never drop or force" in `custom-connector`**

During field mapping, the `custom-connector` skill in Anthropic's Claude for Manufacturing plugin names four kinds of data that Claude must review and must neither drop nor force into a column. They are rate-based routing standards, cost elements such as material burden, lower-level assembly costs rolled into a parent, and units. For the first kind the skill gives a specific treatment: a standard in pieces per hour is converted to time per piece through a stated transform, and the original value is kept beside the result.